**We have a spending commitment with Anthropic plus some credits. My understanding is that once we link billing in Ramp Router, those cover everything, Router's own fees included. Correct?**

Only partly. Linked billing is a beta feature of Ramp Router, the AI router powered by Claude, in which a customer whose Claude Platform organization is billed directly by Anthropic links that organization, and Anthropic then bills for the Claude usage in Ramp Router. For that usage you can use an existing Anthropic commitment or pay as you go, so the commitment part of your understanding holds. The rest does not. Some credits can't be used with linked billing, and any subscription that Ramp Router charges is billed separately from the Claude usage that Anthropic bills.